**Async tools: which calls qualify**

Async tools on the Claude Messages API apply to one kind of call: a direct call from Claude to a custom tool. Your application answers it with a `tool_result` whose `status` is `"running"` and delivers the outcome later. Server tool calls, MCP connector calls, and calls that Claude's code makes through programmatic tool calling are excluded. Those three features can still share a request with async tools, under limits on what each following message may contain. Async tools need no beta header of their own.